**`user.tool_confirmation` from the terminal view**

`user.tool_confirmation` is the event that `ant beta:sessions connect` (`ant` CLI 1.32.0 or later) sends when you decide on a pending tool call in a Claude Managed Agents session. A call waits for approval under an `always_ask` policy, or under `auto` if the server reaches no determination. The input line then reads **Allow tool call?** and offers **Yes**, **No**, and **No, and tell the agent why**. Any reason that you type travels in the event's `deny_message`.